Treat a `503` on a Claude Tag Bundle's repositories as an unknown outcome. In the Claude Tag API (beta, Claude Enterprise organizations only), it means that GitHub failed or refused Claude's requests, or that Anthropic couldn't complete a check, and part or all of the change might be stored already. Read the repository list again to see what it holds. Retry with exponential backoff only if the change is still needed, and limit the attempts, because some causes last.